Using a term that a competitor coined reinforces that competitor's positioning. To prevent this, a brand should note which competitor-coined terms to keep out of its own copy. The recommendation belongs to the terminology management guidance of brand-review, the skill that reviews content against brand guidelines in the marketing plugin from Anthropic's knowledge-work-plugins GitHub repository.